**Stopping Claude Code from picking up a saved API key on Windows**

A Windows user who once saved an API key as a permanent environment variable will keep being charged at API rates in Claude Code, even while logged in with a claude.ai subscription. The lasting fix is to open the System Environment Variables settings, delete the entry that holds the key, and restart the terminal. The entry to look for is named `ANTHROPIC_API_KEY`.